**On-demand retrieval through a tool or skill (Claude API cost lever)**

On-demand retrieval means taking a large reference document out of every Claude API prompt and exposing it through a tool or skill, so the model pulls in only the sections a task requires. The goal is fewer input tokens per request. Two conditions argue against it. If most calls consult most of the document anyway, leaving it in the cached prefix (the stable start of the prompt stored by prompt caching) is already cheap. If the project's eval shows misses on cases that depend on rules the model now has to go looking for, the document should stay inline.